Version 1.x of the `anthropic` Python SDK breaks two groups of request parameters that 0.x accepted. The first group is the sampling arguments `temperature`, `top_p` and `top_k`, which left the Messages method signatures. The second is `output_format`, the structured-output argument, but only when its value is a raw dict or TypedDict; a class passed to helpers such as `parse()` is unaffected. Both lines below are 0.x code that needs editing.

```python
client.messages.create(..., temperature=0.2)
client.beta.messages.create(..., output_format={"type": "json_schema", "schema": Order.model_json_schema()})
```